# Questions administrators ask when search changes or disappears in Claude Desktop on 3P

**We mapped Web Search to our MCP server, and now there is no search. Why?**
In Claude Desktop on third-party (3P), version 20.24353.0 or later, a remote `managedMcpServers` entry can carry `"replacesBuiltinTools": { "WebSearch": "search_web" }`, with your tool's own name as the value. Web Search is off in that setup if the built-in `websearch` server is also configured, or if `disabledBuiltinTools` lists `"WebSearch"`. Confirm as well that your tool takes the terms in an argument named `query`.

**Why do some devices ignore the mapping?**
Versions before 20.24353.0 search through the inference provider.

**Our gateway converts Anthropic requests to OpenAI chat completions. Does search carry over?**
It needs explicit handling, because the Anthropic server tool `web_search_20250305` has no chat-completions counterpart. The translation layer has to run the search when the model asks for it and put `server_tool_use` and `web_search_tool_result` blocks in the response. Your account team can provide a reference implementation.

**Brave image search is enabled, so why can't a user get images?**
Image search, which needs version 20.10192.0 or later and `provider` set to `brave`, doesn't work in Code sessions. It is also unavailable if you turned off web search or require approval for it, or if the user blocked the search server.

**Why is one user prompted before image searches?**
These searches run without asking unless that user set the search server to **Needs approval** or `mcpPersistentAlwaysAllowEnabled` is `false`.

**Can we drop images and keep web search?**
Yes. In the `websearch` entry's `toolPolicy`, set `image_search` to `"blocked"`.